A freelance developer named Kwame is building a support console on Amazon Bedrock. His client asked for a panel that receives activity from one part of a session as a running feed, and he wants to know which address to connect to.

The answer is Stream Session Thread Events, an endpoint in the Claude API's beta reference for Amazon Bedrock that streams a thread's events. It uses the GET method, and its path names the session first and then the thread inside it:

```
GET /anthropic/v1/sessions/{session_id}/threads/{thread_id}/stream
```

Kwame replaces `{session_id}` and `{thread_id}` with his own identifiers. The last segment matters: `/stream` streams the events, while the same path ending in `/events` lists them. His panel also has to accept a built-in tool call's result as either a `user.tool_result` event or an `agent.tool_result` event.